A `deployment_run` object in Claude Managed Agents (beta) records one trigger attempt of a deployment. Its fields are `type`, `id`, `deployment_id`, `trigger_context`, `session_id`, `error`, `agent` and `created_at`, and the nested `agent` holds `type`, `id` and `version`. This example is a failed run triggered by the schedule:

```json
{
  "type": "deployment_run",
  "id": "drun_01abc124",
  "deployment_id": "depl_01xyz",
  "trigger_context": { "type": "schedule", "scheduled_at": "2026-05-09T00:00:00Z" },
  "session_id": null,
  "error": { "type": "environment_archived_error", "message": "environment `env_01abc` is archived" },
  "agent": { "type": "agent", "id": "agent_01ghi789", "version": 3 },
  "created_at": "2026-05-09T00:00:01Z"
}
```